`ToolRunner`, reached through `client.Beta.Messages` in the C# SDK, returns a runner that sends Claude API requests and runs the tools Claude calls. The feature is in beta. Its arguments are a `MessageCreateParams` object, a collection of tools (here a previously defined `getWeatherTool`), and a `maxIterations` value that bounds the loop. An `await foreach` statement receives each response message in turn.

```csharp
var runner = client.Beta.Messages.ToolRunner(
    new MessageCreateParams
    {
        Model = Model.ClaudeOpus5_6,
        MaxTokens = 1024,
        Messages = [new BetaUserMessageParam { Content = "What's the weather in Lisbon?" }],
    },
    [getWeatherTool],
    maxIterations: 10
);

await foreach (var message in runner)
{
    // Read each response message here.
}
```